Amazon Bedrock is described in Anthropic's financial services guide to building autonomous AI agents as AWS's fully managed service that delivers enterprise-grade security, privacy and responsible AI capabilities. According to the guide, deploying Claude, Anthropic's family of AI models, through Bedrock does two things. It eliminates the infrastructure complexity that typically slows innovation, and it supplies the governance controls and compliance frameworks that financial services require.